A recruiting app has just refreshed a hiring manager's Slack token and needs the agent's stored copy to match. The developer copies the call that originally added the credential and is about to pass the vault ID first again. Rotation works differently in Claude Managed Agents (beta), where a vault holds MCP server credentials.

In the Anthropic Java SDK, `credentials().update` takes the credential ID as its positional argument, and the vault ID moves into the builder through `.vaultId(...)`:

```java
client.beta().vaults().credentials().update(credential.id(),
    CredentialUpdateParams.builder()
        .vaultId(vault.id())
        .auth(BetaManagedAgentsMcpOAuthUpdateParams.builder()
            .accessToken("xoxp-new-...")
            .expiresAt(OffsetDateTime.parse("2026-05-15T00:00:00Z"))
            .build())
        .build());
```

By contrast, `credentials().create` has `vault.id()` in the first position. The recruiting app needs both IDs on hand for each manager in order to rotate a token.